**Does the message I pass to `ant messages create` have to be strict JSON with every key quoted?**

It doesn't. `ant messages create` is the `ant` CLI's command for calling Claude's Messages API from a terminal, and its `--message` value can leave both the keys and the role unquoted. In the example below, only the content text has double quotes, and single quotes wrap the whole value for the shell:

```bash
ant messages create \
  --model claude-opus-5-6 \
  --max-tokens 1000 \
  --message '{role: user, content: "Suggest a name for a bakery."}'
```

The model goes in `--model` and the token limit in `--max-tokens`, spelled with a hyphen. When the call finishes, the CLI prints the JSON response to the terminal.